**Q: How does the S&P Global funding-digest skill cope with a huge coverage list, or with a sector that turns up almost no companies?**

For multi-sector digests covering 100+ companies, the skill in the anthropics/financial-services GitHub repository tells Claude to batch all API calls in groups of 15–20. It prioritizes depth on notable deals over completeness on minor ones. The opposite problem appears under the label "Stale seeds". If competitor expansion (growing a sector's list outward from its starting, or seed, companies) returns very few results, those seeds may be too niche. The remedy is to broaden the list by adding 2–3 more well-known names and running the expansion again.